**What "batch actions" means in computer use**

Putting several actions into a single turn is what the computer use tool calls batch actions. The capability was part of the release that took computer use out of beta on the Claude API on August 19, 2026, for Claude Opus 4.8, Claude Sonnet 5, Claude Opus 5, Claude Mythos 5, and Claude Fable 5. That release also did away with the beta header, switched `zoom` on by default, and let each member be configured through `configs`. Developers got these features from the toolset named `computer_toolset_20260801`.